# What gets blocked and what gets through under ZDR on Claude Platform

Features that are not eligible for zero data retention (ZDR) do not all respond the same way when a ZDR organization calls them. Three cases show the range. Legacy ZDR is one form of the arrangement, and Enterprise Frontier Safeguards (EFS) ZDR, in beta, is the other.

**The request goes through.** Under Legacy ZDR, this is the default for a feature marked "No": nothing blocks it unless Anthropic's feature eligibility table says otherwise. The Files API stores files, the Batch API stores jobs, and code execution runs in persistent containers. That data is retained according to each feature's documented policy, and using the feature is a choice to step outside Legacy ZDR for that data alone.

**The request is sometimes refused.** Message threads are a stated exception. Under Legacy ZDR and EFS ZDR, the Claude API blocks some `/v1/messages` requests that include `thread` and answers with a `400` `thread_unsupported_request` error. Sending the full conversation without `thread` is the alternative. Where threads are used, they do not affect the organization's use of other ZDR-eligible features, although a thread's retention does cover async tool calls running on it.

**Availability depends on the workspace.** Under EFS ZDR, or with Anthropic Human Review off, Anthropic's Claude Managed Agents service runs sessions only in some workspaces. A session is a stateful resource, and its transcript persists until you delete it. Managed Agents (`/v1/agents`, `/v1/sessions`, `/v1/environments`) is ZDR eligible only when self-hosted under Legacy ZDR, and none of its sub-features is eligible for HIPAA readiness.